Who controls the instructions decides how Claude Platform classifies a product that summarizes meetings with Claude. When the developer is the sole author and users have no way to extend or alter what was written, instructions are limited and the offering is non-promptable. Adding a route to open-ended output makes it promptable, whether that route is a chat, prompted edits to the summary, or instructions customized in the user's own words. This distinction applies to the meeting recap product.